**The MCP Apps JSON-RPC dialect**

An MCP App, an interactive interface rendered in the chat, communicates with its host application through a JSON-RPC protocol that forms its own dialect of the Model Context Protocol (MCP). Its requests and notifications fall into three groups:

- Some are shared with the core MCP protocol, such as `tools/call`.
- Some are similar to core ones, such as `ui/initialize`.
- Most are new and carry a `ui/` prefix in the method name.